**`truncated` and the `gap` envelope in webhook mode**

In webhook mode of the Model Context Protocol Events extension (SEP-3415, created 2026-10-05), `truncated` appears in the response to `events/subscribe`, both on the first subscribe and on a refresh. It signals skipped events and comes with a fresh cursor, the opaque stream position the server reset to:

```
{id, refreshBefore, cursor:<fresh>, truncated:true, ...}
```

For a gap that the server detects between refreshes, it POSTs a control envelope instead, so that the client does not have to wait for its next refresh to find out:

```json
{"type":"gap","cursor":"<fresh>"}
```